**Choosing how to define agents and environments**

Should an agent or an environment in Claude Managed Agents (beta) be created through direct endpoint calls or described in a file? For most users, the recommended route is the file. Definitions live in version control, and a command-line step syncs them. The CLI works against the same Managed Agents endpoints that the SDKs call, because those endpoints form the API underneath both. The sync command is `ant apply`.